An engineer at a small concert venue is planning Windows software in which performers join a video session and an audience watches it. Before sketching the design, he wants to know which types cover the sending side, the watching side, and the sound and picture.

The Zoom Video SDK for Windows has four broadcast streaming classes, listed under Streaming in the API reference of the partner-built Zoom plugin in Anthropic's knowledge-work-plugins repository. `IZoomVideoSDKBroadcastStreamingController` is the broadcast controller, and `IZoomVideoSDKBroadcastStreamingViewer` is the broadcast viewer. The other two are callbacks: `IZoomVideoSDKBroadcastStreamingAudioCallback` for broadcast audio and `IZoomVideoSDKBroadcastStreamingVideoCallback` for broadcast video.

All four names share the prefix `IZoomVideoSDKBroadcastStreaming`, so he can search the SDK for that string. They are listed apart from `IZoomVideoSDKLiveStreamHelper`, the helper class for RTMP live streaming.